# Decision guide: did the tool run?

Several Claude Code tool errors arrive in place of a result. The right response depends on what the message says about the tool's action.

| Message | State of the action | Your move |
| :- | :- | :- |
| `Error: No such tool available: <tool name>` | The name isn't in the session's tool list, or Claude Code cut it to 200 characters | Nothing for a single case; Claude gets the error as the result and the turn goes on |
| `MCP server "<name>" is disabled — re-enable it via /mcp to use its tools` | Did not run; Claude Code never connected | Leave it if the server is off on purpose, or switch it on from `/mcp` |
| `Permission prompt tool returned an invalid result.` | Did not run | Fix the answer returned by the tool passed to `--permission-prompt-tool` |
| `MCP server "<name>" connection closed before the tool call was answered.` | Unknown | Check the service before any retry |

The third row can be surprising. When Claude Code can't read the permission prompt tool's answer, the waiting call stays unexecuted even if that answer meant to allow it.

The last row carries a risk of duplication. It applies to HTTP MCP servers and claude.ai connectors whose connection broke before the server answered. A repeat could perform the action twice, for example by adding a second record. Choose according to what the service shows:

* **The action took place:** don't rerun the tool, and report the outcome to Claude, which received only the error.
* **The action did not take place:** ask Claude to try again. Claude Code reconnects for the next call to one of that server's tools, so you can skip a manual reconnect.